**What to tell a user whose Claude sign-in failed**

"The sign-in didn't complete" is a safe message for a failed attempt in Sign in with Claude, a beta service. "You declined" can be false, because a person who is unable to approve the request comes back with the same result as one who chose to refuse. In both cases the redirect from `auth.claude.com` reports `access_denied`. Your app finds that value in the callback's `error` query parameter, and the presence of that parameter is the signal to halt the flow.